# Worked Example: One Employee's Path to an MCP Access Token

Dana opens an MCP (Model Context Protocol) client at a company that uses the Enterprise-Managed Authorization extension. The extension sets up a delegated flow in which the enterprise identity provider (IdP) stands between the MCP client and the MCP server. Its central token is the Identity Assertion JWT Authorization Grant, abbreviated ID-JAG, which the client obtains from the IdP and trades for an access token at the MCP server's Authorization Server.

**Phase 1: logging in**

1. The client redirects Dana's browser to the enterprise IdP.
2. Dana logs in there.
3. The IdP sends an authorization code back through the browser, which passes it to the client.
4. The client makes a token request to the IdP with that code.
5. The IdP answers with an ID Token. Dana is now logged in to the client, and the client stores the ID Token.

**Phase 2: reaching a server**

6. The client asks the IdP to exchange the stored ID Token for an ID-JAG.
7. The IdP evaluates policy, considering group membership, role assignments and conditional access rules, and responds with the ID-JAG.
8. The client sends the ID-JAG in a token request to the MCP Authorization Server.
9. That server validates the ID-JAG and returns an MCP access token.
10. The client calls the MCP Resource Server with the access token and receives responses with data, repeating as needed.

**If Dana is not authorized**

The policy check in step 7 happens before any token is issued. If Dana lacks authorization for that server, she receives an appropriate error, and the client never obtains a token for it.